**Q: Our Claude organization has HIPAA enabled. Other admins mention a notice about Microsoft 365 write tools, but I never got one. Did I miss it?**

You didn't miss anything. Organizations that have enabled HIPAA aren't part of the changes to default blocks and limits on the write tools in Claude's Microsoft 365 connector, so they get no notice.

The limit in question keeps users from choosing Always allow for 11 Outlook, Calendar, and Teams tools, which means they confirm each use in chat and Cowork. With HIPAA enabled, setting a tool to Always allow doesn't end that limit, and neither does adding the connector for the first time. The changes that other Team and Enterprise organizations get on or after December 9, 2026 don't cover yours.